**Our company pays for the hosted Claude Security service. Can I see what it found without leaving Claude Code?**

Yes. When your organization uses the managed Claude Security product, the Enterprise-plan service that scans and monitors connected repositories, the Claude Security plugin can show that product's findings in your session. Enter this command in Claude Code:

```
/claude-security:hosted
```

Read two things before you use it, both headed "Findings from hosted Claude Security": the requirements at https://github.com/anthropics/claude-plugins-official/blob/main/plugins/claude-security/README.md#findings-from-hosted-claude-security and the risks at https://github.com/anthropics/claude-plugins-official/blob/main/plugins/claude-security/SECURITY.md#findings-from-hosted-claude-security.